`xhigh` and `max` are the two effort levels above the default `high` on Claude Fable 5.2, where effort controls thinking depth. Each has a narrow purpose. `xhigh` is for your hardest long-running coding and agentic work, and the step up should follow a gain that you've measured. `max` is reserved for two cases: measuring the ceiling of Claude Fable 5.2, and the rare task in which time and tokens don't matter.